**The `Organization policy` line in Claude Code's `/status`**

`/status` in Claude Code includes an `Organization policy` line. In a session where `ANTHROPIC_BASE_URL` points at an LLM gateway, that line shows this text:

```
not fetched with a custom ANTHROPIC_BASE_URL
```

These are the same sessions in which developers can run dynamic workflows even though an admin turned them off on the Claude Code admin settings page at claude.ai/admin-settings/claude-code.